A project manager's planning assistant condenses long conversations with Claude, and she wants the summaries to keep every deadline. Her developer adds a text box for custom guidance and asks what happens when it is filled in, and what happens when it is left blank.

For `BetaSummarizeCompaction` in the beta Messages API of the Claude API, which compacts a whole conversation into a signed `compaction` block, the summarization prompt is the server's own by default. Supplying `instructions` replaces that prompt for that request. The text is a substitute rather than an addition, so her guidance should describe the whole summary she wants, and it must be sent again on each request where it should apply.

A blank box does no harm. An `instructions` value that is empty or only whitespace counts as absent, and the server's prompt is used.